A systems administrator at a marketing firm set up policy in the claude.ai admin console. Staff sign in to the Claude Desktop app with Enterprise accounts, yet their Cowork sessions ignore the Claude Code rules he wrote there.

Cowork in the Claude Desktop app runs its sessions on Claude Code, but in a Cowork session Claude Code never fetches server-managed settings from the admin console. Signing in with a Team or Enterprise account makes no difference. For Cowork sessions that run on the user's machine, Claude Code by default reads that device's MDM or OS-level policy and its managed settings file. The fix is to deploy policy on the device, for example as `/Library/Application Support/ClaudeCode/managed-settings.json` on macOS or `C:\Program Files\ClaudeCode\managed-settings.json` on Windows. Sessions in a full VM sandbox or on remote VMs don't see that device policy.